**What sorts of things do people ask Claude with Rystad's Ask Analytics?**

The Claude marketplace listing for Ask Analytics, Rystad Energy's connector to its analytics library, gives three typical questions:

- "What has Rystad published on floating offshore wind costs this year?"
- "Summarize Rystad's view on Brent price drivers for 2027 with sources"
- "Which recent reports cover LNG supply in Asia?"

All three are written in plain language. They range from finding what Rystad has published on a topic to requesting a sourced summary of Rystad's view, and they touch offshore wind, Brent prices and Asian LNG supply.